Working backward from an internal Model Context Protocol (MCP) server shows how a Claude Enterprise request got there. Your proxy forwarded it along a route after decrypting it. The proxy had received it through the tunnel client's connection, once it crossed Anthropic's content delivery network (CDN) from Anthropic. Earlier still, the data passed through that CDN between the member's app and Anthropic. These three hops, two of which involve the CDN, make up the data path of an MCP tunnel.